**Rewriting a weak tool definition: a recipe assistant on the Claude API**

A cooking app gives Claude three tools through the Claude API. A tool definition is the name, description and parameter schema that Claude works from when it chooses a tool and fills in its arguments. The app's logs showed four problems, and each was repaired in a definition.

*Wrong tool chosen.* The descriptions read "Searches recipes" for `search_recipes` and "Looks up recipes" for `lookup_saved_recipe`. Both said what the tool does and neither said when to reach for it. That kind of ambiguity is the likely cause when Claude picks one tool over the intended one. The rewrites were "Use when the user wants new ideas from the public catalog" and "Use when the user refers to a dish they saved earlier."

*A tool that was never called.* `scale_recipe` had a very generic schema. The team first searched the tool list for a second tool with the same name, because a name collision also produces this symptom. Finding none, they added `input_examples`, which make the intended use concrete.

*Cuisine values outside the enum.* An enum is a fixed list of allowed values, and this one was very long. An oversized enum is one likely cause of stray values and missing strict mode is another. The team cut the list down; `input_examples` showing valid choices would have been the other remedy.

*Servings sent with the wrong type, plus an invented `unit` parameter.* Wrong types point to an ambiguous schema, and parameters absent from the schema point to over-generation without strict mode. Setting `strict: true` on the tool addresses both, provided the schema lies inside strict mode's supported subset. For the type problem alone, `input_examples` are the alternative.